A button in Samira's Zoom App looks misaligned, but only when the app is open inside the Zoom client on her Windows PC. Samira, a QA tester at a consulting firm, wants to look at the page's elements the way she would on a website.

According to the Debugging Guide in the Zoom plugin for Claude, the Zoom client's embedded browser supports DevTools, the browser's developer inspection tools. On Windows the steps are:

1. Open the Zoom client.
2. Open the Zoom App.
3. Right-click inside the app panel.
4. Select "Inspect Element", if it is available.

The option may be missing on her machine. The guide notes that DevTools availability depends on the Zoom client version and settings, and that not all surfaces support it.